Which tool settings should a developer search for first? At a print shop, an agent operates layout software through the screen and consults a second model about tricky imposition jobs. It calls Claude Fable 5.1 on the Claude API, and an upgrade to Claude Fable 5.2 is scheduled.

Two tool configurations can need changes, and this agent has both.

The first is computer use, which drives the screen. Claude Fable 5.2 returns a 400 error for `computer_20251124` on every platform except Amazon Bedrock, so on the Claude API the agent declares `computer_toolset_20260801` instead.

The second is the advisor tool, in which an executor model does the work and consults an advisor model. Once Claude Fable 5.2 is the executor, the advisor's `model` has to be `claude-fable-5-2` or `claude-mythos-5-2`. Claude Mythos 5.2 is available only to organizations verified through Anthropic's verification programs.